**Testing sessions that change models halfway**

Sessions that switch Claude models deserve coverage in a preserved-thinking test, and they expose a weak assertion. Once the model changes, the Claude API can report dropped thinking with the reasons `model_binding_mismatch` or `organization_binding_mismatch`, neither of which is yours to fix. A check that wants `input_transformations` (returned with the `thinking-binding-controls-2026-08-01` beta header) to be empty turns those expected entries into failures. What the test is hunting for is content your code changed before a thinking block, and the reason that marks it is `prefix_binding_mismatch`. Fail on that value alone.